"Unconfirmed" is neither a yes nor a no. It marks a feature that nobody verified in either direction, so a trial run has to come before any reliance on it. On the Google Cloud platform operated by Anthropic, Claude Models on Google Cloud (Anthropic managed), the label covers thinking block-binding controls and webhooks for Managed Agents. A developer who wants API spans exported to destinations through OpenTelemetry there should look for the platform's name on the API tracing page; without that mention, the feature isn't available.